An accountant's spreadsheets are full of small digits, and Lena, who writes the firm's Windows session-capture app, wants the shared screens she receives to come in at high quality. With the Zoom Video SDK's raw data pipe, the resolution is requested at subscription time. The Zoom plugin's raw-data screen-share example, in `anthropics/knowledge-work-plugins`, asks for 1080p:

```cpp
ZoomVideoSDKErrors ret = sharePipe->subscribe(
    ZoomVideoSDKResolution_1080P,  // Request high quality for screen share
    delegate
);

if (ret == ZoomVideoSDKErrors_Success) {
    shareDataDelegates_[pShareAction] = delegate;
} else {
    delete delegate;
}
```

Here `sharePipe` comes from `pShareAction->getSharePipe()`, and `delegate` is the object that will receive frames. The call returns a `ZoomVideoSDKErrors` value, which Lena compares with `ZoomVideoSDKErrors_Success` to learn whether the subscription worked before she keeps the delegate.